**Manual test plan: unlinking from the user's side in Sign in with Claude**

Run this check before shipping an app that stores refresh tokens for Sign in with Claude. The feature is a Beta Service, and its endpoints, parameters and behavior can change, so repeat the check after changes.

*Setup.* Sign in to the app with a test Claude account, requesting only sign-in scopes, and approve offline access, the permission that lets the app keep its access. This creates a sign-in connection, the record of a lasting link between the app and the account. Confirm that a token refresh succeeds.

*Steps and expected results*

1. On claude.ai, open **Settings > Account** and look under **External apps you signed in to with Claude**. This is where users remove the link.
2. Unlink the app. Expect nothing to arrive at your backend, because Anthropic sends the app no notice of the unlink.
3. Trigger a refresh for the test user. The refresh token stops working at once, so the call fails with `invalid_grant`.
4. Inspect the app's state. The test passes only if the user now counts as signed out.
5. Follow the recovery path. It must lead to a fresh sign-in that asks for offline access. In a build that holds tokens per device, confirm that this sign-in waits for the user to begin it, since it ends the tokens on the user's other devices.
6. Finish the sign-in and approve offline access. An unlink can't be undone, so expect a new connection.

*Timing note.* Avoid using other tokens as evidence in step 3. After the connection ends, the access token can keep working for a few minutes, and the ID token remains valid until it expires, 10 minutes after issue.